**Recovering replies from a stopped research turn**

To see what the research analyst wrote after Stop was pressed, wait until the abandoned turn finishes and then reopen the chat from the sidebar. In the Chat SDK × Claude Managed Agents quickstart, those replies will not show up in a follow-up request: the server-side bridge between the chat handler and the session drops them so they are not posted there. Reopening works because the transcript is replayed in full from a record that kept every reply, namely the Managed Agents session's event log.